The Binder Gauntlet skill, in Anthropic's GitHub repository anthropics/life-sciences, guides Claude through designing and checking de novo miniprotein binders. Its reference file `binder-gauntlet/references/developability-checks.md` includes a termini check. For each designed binder, Claude computes the relative SASA (solvent-accessible surface area) of the first 3 and last 3 residues. It also measures the minimum distance from those residues to any atom of the target in the complex model, meaning the structure of binder and target bound together.